**When should my code take the assistant message back off a fallback credit retry?**

*I continue partial responses by default and want a rule for backing out.*

Three errors in fallback credit (beta, header `fallback-credit-2026-07-01`) call for resending without the appended assistant message, the one that holds the refusal's partial response:

1. The error about requests with `output_format` set, returned when the request used `output_config.format`.
2. The error about a forced `tool_choice`, meaning `any` or `tool`.
3. The "does not match the original refused request" error, when the cause is a partial response that doesn't match or isn't accepted.

Keep sending the token on the resend. The exception is a request where server tools ran and an output format or forced tool was also set: both forms fail there, and the token must be discarded.